Some deployments of self-hosted Claude Managed Agents sandboxes (beta) need more control than the `ant` CLI worker or an SDK worker offers. In that case, write the worker yourself. Existing implementations to study are in `lib/environments` of the Go SDK, `src/lib/environments` of the TypeScript SDK, and `src/anthropic/lib/environments` of the Python SDK. The API that your own worker calls directly is the set of Environments Work endpoints.